The value that a Claude Messages API request expects in `file_id` arrives under a shorter name, `id`, on the object returned at upload time. That same object reports how many bytes the file contains in `size_bytes`. In the TypeScript SDK (0.119.0 or later), both come from awaiting the Files API method `client.files.upload`:

```typescript
import Anthropic, { toFile } from "@anthropic-ai/sdk";
import fs from "fs";

const client = new Anthropic();

const file = await toFile(fs.createReadStream("report.pdf"), undefined, {
  type: "application/pdf",
});
const uploaded = await client.files.upload({ file });

const source = { type: "file", file_id: uploaded.id };
console.log(uploaded.size_bytes);
```